A junior associate has been told to prepare a family's year-end performance document with Claude. She wants to gather everything up front so that she doesn't have to stop halfway and chase a senior colleague for details.

Her checklist is step one of the client-report skill in Anthropic's anthropics/financial-services repository, which sets five report parameters:

- **Client name** and household.
- **Reporting period**: quarter, YTD (year to date), annual or a custom range.
- **Accounts**: all accounts or a specific account.
- **Benchmark**: the S&P 500, a 60/40 blend, or a custom benchmark matching the IPS (the investment policy statement).
- **Firm branding**: logo, colors and disclaimers.

For a year-end document she would choose the annual period, decide whether it covers every account or just one, and look up the benchmark in the IPS, which the skill says to use.